An engineering manager, Tomás, reads the review of a proposed vulnerability fix and wonders what it was meant to check. He wants to know what the reviewer was looking for before he lets his team apply the change.

In the Claude Security plugin for Claude Code, the patch review brief gives the reviewer a single question: "what can an attacker do with this change in place that they should not be able to — a path the change opens, or the finding's own exploit still reachable by another route?"

The question has two halves. The first covers a new way in that the patch itself creates. The second covers the original finding, meaning the vulnerability being patched, when an attacker can still exploit it some other way. Tomás should read the review as an answer to that one question, asked of the code with the change in place.